The instrument-data-to-allotrope skill, part of Anthropic's Bio-Research plugin, flattens hierarchical ASM JSON to 2D CSV by one core principle: each measurement becomes one row. Metadata such as the analyst, the measurement time and the instrument details is repeated on every row. In the guide's cell-counting output, both samples carry the same analyst, timestamp and instrument:

```csv
sample_id,viable_cell_density,viable_cell_density_unit,viability_percent,analyst,measurement_datetime,instrument_serial_number,instrument_model
Sample_A,2500000,(cell/mL),95.2,jsmith,2024-01-15T10:30:00Z,VCB001,Vi-CELL BLU
Sample_B,1800000,(cell/mL),88.7,jsmith,2024-01-15T10:30:00Z,VCB001,Vi-CELL BLU
```